**I'm new to AWS permissions. My backend only has to send prompts to Claude and run some batch jobs through Claude Platform on AWS. Do I have to give its role full access, or is there something smaller off the shelf?**

Attach `AnthropicInferenceAccess`. Among the AWS managed policies for Claude Platform on AWS, it is the narrowest one that is enough to run inference, and it handles your two cases: synchronous requests and batches.

Its grants are `Get*`, `List*`, `CreateInference`, `CreateBatchInference`, `CancelBatchInference`, `DeleteBatchInference`, `CountTokens`, and `CallWithBearerToken`. `CreateInference` authorizes `POST /v1/messages`, and `CreateBatchInference` authorizes `POST /v1/messages/batches`. Fetching batch results falls under `GetBatchInference`, which the `Get*` wildcard includes.